# The scope and source attributes of effective spend limits in Terraform

The Anthropic Terraform provider, published in the GitHub repository `anthropics/terraform-provider-anthropic`, manages an Anthropic organization and its Claude Managed Agents resources as code. It is public beta software, and breaking changes may require updates to a configuration. One of its data sources, `anthropic_effective_spend_limits`, returns a read-only list named `items`. Each row reports a member's effective spend limit and spend for a period, which is "daily", "weekly" or "monthly".

Two attributes of each row, `items.scope` and `items.source`, are read-only and are built from the same set of nested variants. A variant here means one of the named attribute blocks nested under `scope` or `source`. There are seven of them, and the list is identical in both places: `organization`, `organization_service`, `rbac_group`, `seat_tier`, `usage_tier`, `user` and `workspace`.

The variants differ in what they hold. Three of them carry a single read-only String that the schema lists by name and type only. The `organization_service` variant holds `service`. The `rbac_group` variant holds `rbac_group_id`. The `seat_tier` variant holds a String that repeats the variant's own name, so its full path is `items.scope.seat_tier.seat_tier` under `scope` and `items.source.seat_tier.seat_tier` under `source`.

Two variants have nothing beneath them. The schema gives `organization` and `usage_tier` their own nested entries under both `items.scope` and `items.source`, but lists no attributes in either. This separates the two similarly named tier variants: `seat_tier` has a String inside it, while `usage_tier` lists no nested attribute.